Several per-session needs in the Claude Managed Agents beta are met at creation time. Mounting a repository uses `resources`, sending a first message uses `initial_events`, and supplying vault credentials uses `vault_ids`. A spending cap goes in `budget`, a label in `title`, and key-value pairs in `metadata`. Enabling async tools is done with `"async_tools": {"type": "enabled"}`. All seven accompany the mandatory `agent` and `environment_id` in the CreateSession request.